**Claude Haiku 4.5 + computer use: which beta version, and what else runs on it?**

Claude Haiku 4.5 goes with `computer_20250124`, an earlier beta version of the computer use tool that needs the `computer-use-2025-01-24` beta header on each request.

Four other models are listed for that version: Claude Sonnet 4.5, Claude Opus 4.1, Claude Sonnet 4 and Claude Opus 4. All four are retired on Anthropic-operated platforms. Partner-operated platforms set their own retirement schedules, so a model's status on a partner's platform has to be checked against that partner's schedule. Before moving to a model that accepts `computer_toolset_20260801` but not `computer_20250124`, such as Claude Opus 5.6, upgrade the integration to the toolset.